An IT administrator at a design agency is asked to approve a tool that lets staff query HR records through Claude. His first question is about access. In the HR system, a team lead can see some records and the head of people can see more. Would connecting it to Claude flatten those differences?

According to the Shapes listing in the Claude Marketplace, it would not. Shapes MCP connects Claude to live HR data, and the listing states: "Your existing Shapes permissions carry through to every conversation, so everyone only sees what they're already allowed to." The access a person already holds in Shapes applies in each Claude conversation they have. By the listing's account, the team lead and the head of people would each see, through Claude, only the HR data that Shapes already permits them to see.